**Q: I expected `claude plugin eval` to pick up the MCP servers I use every day in Claude Code, but their tools are missing in the runs. So are my plugin's own MCP tools. Why?**

Your personal MCP servers don't load in an eval run. For the plugin's MCP tools, runs use mocks by default, which are files that stand in for a real server's answers. If a plugin tool is missing, add a mock file for it: a `<tool>.md` under `mocks/<server>/` answers one tool. You can also grant the plugin's real servers and use those instead of mocks.

One warning applies to mocks. Mocked cases fail on a machine that has a `managed-mcp.json` file, so run such a suite on a machine without one.